Each new franchise of a meal-kit company gets its own set of supplier logins for an ordering agent built on Claude Managed Agents. The backend must set up storage for a franchise, add logins to it, and later show head office what exists. The developer has been hunting for separate "create" and "list" URLs.

In the Managed Agents API (beta), both actions share one collection path, and the HTTP method decides: `POST` creates and `GET` lists. A vault is the container of secrets, and a credential is one secret inside it.

```
POST /v1/vaults                          CreateVault
GET  /v1/vaults                          ListVaults
POST /v1/vaults/{vault_id}/credentials   CreateCredential
GET  /v1/vaults/{vault_id}/credentials   ListCredentials
```

The backend creates a vault per franchise, then posts each login to that vault's `credentials` path. ListCredentials covers a single vault, so an overview of all franchises lists the vaults first and then each vault's credentials.